An app can set the `fallbacks` field correctly on a Claude Messages API request and still receive a refusal, because the model meant to take over has used up its rate limits. Attempts draw on the limits of the model that runs them, so room on the requested model doesn't cover the retry. The remedy is to estimate how many refusals will occur and give the fallback model limits large enough for them. This capacity planning is part of using server-side fallback, which is in beta.